# The four settings of `tool_choice` in the Claude Messages API

A Messages API request lists the tools that Claude may use in `tools`. A second parameter, `tool_choice`, sets how much freedom Claude has in using them. The Java and PHP SDKs name it `toolChoice`, and the C# and Go SDKs name it `ToolChoice`. It takes one of four types: `auto`, `any`, `tool` or `none`.

Consider a request to Claude Opus 5 that defines three tools: `get_order_info`, `send_email` and `create_invoice`.

| `tool_choice` value | What Claude Opus 5 may do | What is ruled out |
| --- | --- | --- |
| `{"type": "auto"}` | Call any of the three tools, or reply without a tool | Nothing |
| `{"type": "any"}` | Call one of the three, choosing which | A reply with no tool call |
| `{"type": "tool", "name": "send_email"}` | Call `send_email` | The other two tools, and a reply with no tool call |
| type `none` | Reply without tools | Every tool call |

With `auto`, both the decision to call and the choice of tool belong to the model. The `any` type removes the first decision and keeps the second. The `tool` type removes both, because the developer names the tool.

When the parameter is omitted, the default follows from the rest of the request. A request that provides tools is treated as `auto`, and a request that provides no tools is treated as `none`.

The `any` and `tool` types are together called forced tool use. Both return a 400 error on Claude Fable 5.2 and 5.1, Claude Mythos 5.2 and 5.1, Claude Opus 5.6 and 5.5, and Claude Sonnet 5.6 and 5.5. Other models, including Claude Opus 5, accept them, except with manual extended thinking (`thinking: {type: "enabled"}`), which returns an error.